Legacy COBOL and Java migration, quant notebooks and models, and test and review automation are tasks for engineers and quants, which Anthropic's financial industry guide places under its Code pillar. Deal room prep, KYC and onboarding, and portfolio and ops reviews belong to business operators and analysts, who are served by the Cowork pillar with humans in the loop. Drafting policies and memos, synthesizing research, and writing email and client communications apply to every knowledge worker and fall under the Chat pillar. Together these make up the three pillars by which the guide organizes Claude.